Each organization has a share of compile time for the JSON output schemas it sends with Claude structured outputs, and a wide variety of schemas can use it up. After that, even a previously compiled schema may be refused, so wait and retry or cut the number of distinct schemas. The response is a 529 on Claude Models on Google Cloud (Google managed) and Amazon Bedrock. Elsewhere it is a 429 `rate_limit_error` with the error code `schema_compilation_rate_limit_exceeded`. Claude 5.5 and earlier models differ on certain rules.